The clinical-trial-protocol skill in Anthropic's anthropics/life-sciences repository sets out, in Section 10.2, who is notified when a study terminates early. FDA is notified for IND/IDE (Investigational New Drug or Investigational Device Exemption) studies, within the timeframe that regulations require. The institutional review board (IRB) is told immediately, with the reason. All enrolled participants receive a letter, all sites are notified, and the ClinicalTrials.gov status is updated to "Terminated" with the reason.